Streaming the events of a single session thread in the beta Bedrock API of the Claude Platform uses a path with no `events` segment: `GET /anthropic/v1/sessions/{session_id}/threads/{thread_id}/stream`, named Stream Session Thread Events. Getting the same thread's events as a list does use that segment, in `GET /anthropic/v1/sessions/{session_id}/threads/{thread_id}/events`, which is named List Session Thread Events.